An associate at a boutique advisory firm has installed Anthropic's Investment Banking plugin from the anthropics/financial-services repository on GitHub. He wants a blind one-page summary of a company his firm is selling and wonders what he has to type for the right skill to pick up the request.

The plugin's teaser skill, which drafts anonymous one-page company summaries for sell-side M&A processes, lists five trigger phrases: "teaser", "blind teaser", "anonymous profile", "one-pager for process", and "draft teaser for sell-side". A request such as "prepare a blind teaser for our client" contains one of them. The associate should note that the plugin's `/one-pager [company]` command is a different tool: it makes a one-page strip profile for pitch books. The plugin's command for the anonymous document is `/teaser [company]`.